The Upload tag of the Zoom Clips API contains three POST operations, as listed in the Clips reference of the partner-built Zoom plugin for Claude:

```
POST /clips/files
POST /clips/files/multipart
POST /clips/files/multipart/upload_events
```

The first uploads a clip file and has the operation ID `UploadClipFile`. The second uploads clip multipart files and has the operation ID `UploadIqMultipartClipFile`. The third initiates and completes the multipart file upload for a clip.